**`resumption_token_invalid`**

`resumption_token_invalid` is an error returned with HTTP status 400 by the Claude API beta Messages endpoint. It concerns `resumption.token`, the token that comes from a paused response. The error means the token is malformed or was not issued by Anthropic. To resolve it, the caller sends the token from the paused response, unchanged.

```
error_code: "resumption_token_invalid"
details: BetaResumptionTokenInvalidErrorDetails
```